**Reference card: kickoff events for Managed Agents sessions in Python**

One method, `client.beta.sessions.events.send`, delivers input to a Claude Managed Agents session. It takes the `session_id` and a list named `events`. Each event is a dictionary whose `type` decides the remaining fields.

| Event `type` | Fields shown below | Purpose |
|---|---|---|
| `user.message` | `content` | Send the agent a message |
| `user.define_outcome` | `description`, `rubric`, optional `max_iterations` | Ask for one checkable deliverable, graded against a rubric |

**Message form.** `content` is a list of blocks.

```python
message = {
    "type": "user.message",
    "content": [{"type": "text", "text": "Review the auth module"}],
}
```

**Outcome form.** `rubric` is an object with `"type": "text"` and the criteria in `content`. The rubric here is a shortened example.

```python
STARTER_RUBRIC = """# Report rubric
- Output is a single `report.md` in /mnt/session/outputs/
- Every claim cites a source URL
"""

outcome = {
    "type": "user.define_outcome",
    "description": "Write a competitor-pricing report as report.md",
    "rubric": {"type": "text", "content": STARTER_RUBRIC},
    "max_iterations": 5,
}
```

**Sending.** Choose exactly one of the two forms to start the work. With an outcome, the harness grades every iteration and the agent revises until the rubric is met.

```python
with client.beta.sessions.events.stream(session_id=session.id) as stream:
    client.beta.sessions.events.send(session_id=session.id, events=[message])
    for event in stream:
        ...  # process events
```

**Ordering rule.** Open the stream ahead of the send. A stream carries nothing that happened before it opened, so one opened late starts partway through the session's activity.

**Reconnection.** A stream can fail, or close without an error while the turn is unfinished. Reconnect until the status that ends the turn has been read.